The contact page claude.com/contact-sales connects an organization with Anthropic sales, and it is the place to ask about trialing the Claude API. This option is meant for those evaluating the API for enterprise use. No self-serve trial exists, so a trial cannot be switched on from a new account. Developers outside an enterprise evaluation start by buying credits or by claiming those included in a Max, Ultra, or Team plan.